**What does "middleware" mean in the Claude SDK?**

*I keep seeing that word in the refusal retry setup. I'm a beginner. Is it a proxy server that I have to deploy?*

No, it lives inside the SDK. SDK middleware is code that runs around each request: before the SDK sends it and after the response arrives. You can use it to run your own code at those two points. Client-side fallback (beta) is built this way: it retries a refused request on the next model in your list. In Python, you pass it when you create the client:

```python
from anthropic import Anthropic, BetaRefusalFallbackMiddleware

client = Anthropic(
    middleware=[BetaRefusalFallbackMiddleware([{"model": "claude-opus-4-8"}])],
)
```

It handles calls to the beta Messages methods, such as `client.beta.messages.create`.